**Can't get our GKE cluster to 1.36.3-gke.1767000 this quarter. Is installing self-hosted Claude Managed Agents on the older version risky?**

It works from 1.35.2-gke.1269000 on, but there's a hazard to manage. Before 1.36.3-gke.1767000, the install uses the `v1alpha1` API of the Agent Sandbox add-on, and an automatic GKE upgrade can break your sandboxes.

What you do depends on the release:

- **New install of the latest release:** Hold automatic upgrades, install, and then migrate your sandboxes before the hold ends.
- **Release 0.16.0:** Stay on GKE 1.35 and hold automatic upgrades. GKE can't take a cluster back to an earlier minor version, so an upgrade past 1.35 can't be undone.